# Incident review: a customer workspace that took four attempts

**Summary.** A platform that offers Enterprise Frontier Safeguards (EFS) to its customers on Claude Platform tried to prepare a workspace for one new customer. Four separate obstacles delayed the work, and each had a known fix.

**Attempt 1.** The engineer tried to turn on EFS on the Default Workspace, and Anthropic refused. The Default Workspace accepts neither turning EFS on nor turning Anthropic Human Review off, so the team moved to a different workspace.

**Attempt 2.** The same change was refused in the second workspace, this time because the Compliance API was off. Anthropic requires it to be on before EFS is turned on and also before Human Review is turned off. The team turned on the Compliance API.

**Attempt 3.** In the Claude Console, the engineer couldn't find the checkbox **Use this workspace exclusively for one of your customers**. No user profile existed yet, and the checkbox needs at least one. It appeared after the customer's user profile was created. Had it stayed missing, the next step would have been to ask the Anthropic account team.

**Attempt 4.** Attaching the customer's bucket was refused because Human Review was still on, a rule that covers keys as well as buckets. The engineer sent one Admin API request that set both storage fields, which attached the bucket and turned off Human Review together.

**Changes to the setup procedure:**

1. Choose any workspace except the Default Workspace.
2. Confirm that the Compliance API is on.
3. Create the customer's user profile before looking for the checkbox.
4. Combine the bucket attachment and the Human Review change in a single Admin API request.